**`OfString` only takes the agent ID. Where does a version number go when I start a Managed Agents session in Go?**

Switch to the typed variant of the union. For Claude Managed Agents, `anthropic.BetaSessionNewParamsAgentUnion` has an `OfBetaManagedAgentsAgent` field that accepts an `anthropic.BetaManagedAgentsAgentParams` with both `ID` and `Version`, which pins the session to that version of the agent. Wrap the version with `anthropic.Int`:

```go
session, err := client.Beta.Sessions.New(ctx, anthropic.BetaSessionNewParams{
    Agent: anthropic.BetaSessionNewParamsAgentUnion{
        OfBetaManagedAgentsAgent: &anthropic.BetaManagedAgentsAgentParams{
            ID:      agent.ID,
            Version: anthropic.Int(agent.Version),
        },
    },
    EnvironmentID: environment.ID,
})
```

Watch the spelling across releases. Go SDK 2.16.0 and earlier call the field `OfBetaManagedAgentsAgents`, with a trailing "s".